**Manual mode, too many prompts for harmless read commands. Quick fix?**

Run `/fewer-permission-prompts` in your Claude Code session. The command looks through your recent transcripts, finds the read-only Bash and MCP calls that come up commonly, and adds them to an allowlist. You can stay in Manual mode, the permission mode where you approve most edits and commands yourself, with fewer interruptions for calls that only read.

Note where the allowlist is written: `.claude/settings.json`, the file that belongs to the repo. If you commit it, those `allow` rules apply to everyone who works in the repo, taking effect for each person after they accept the trust dialog for that folder.